**Three kinds of client input, one Ruby method (Claude Managed Agents beta)**

Prompting the agent, ruling on a paused tool call and returning a custom tool's output look like separate jobs, yet Ruby code performs all of them the same way. Only the hash changes: `type` is `"user.message"` for a prompt, `"user.tool_confirmation"` for a ruling and `"user.custom_tool_result"` for an output. Put the hash in the `events:` array, supply the session ID, and call the method spelled with an underscore at the end, `send_`:

```ruby
client.beta.sessions.events.send_(
  session.id,
  events: [{type: "user.tool_confirmation", tool_use_id: event.id, result: "deny"}]
)
```